# Settings dictionary for operators moving self-hosted Claude Managed Agents to 0.20.0

Each entry names a setting, the starting releases that make it relevant, and the problem it addresses.

**`CMA_SANDBOX_WORKSPACE_KEEP`** (Docker Compose, from 0.16.0 or earlier). A session's `/workspace` usually remains for 7 idle days, so the host needs disk space for it. A shorter value in `.env` reduces that period:

```
CMA_SANDBOX_WORKSPACE_KEEP=3d
```

**`compaction.summary_triggers`** (from 0.17.0 or earlier). Long sessions fail if a model gateway, proxy, or inference provider refuses compaction requests. In that case, list every model ID here with a token count equal to 60% of the model's context window.

**`limits.event_stream_idle_timeout`** (from 0.16.0 or earlier). Releases after 0.16.0 began closing event streams that see no event for 10 minutes. Raise this value while your clients can't yet reconnect and list past events.

**`limits.max_event_read_bytes`** (from 0.16.0 or earlier). A session holding hundreds of megabytes of events can end permanently unless this limit exceeds its size and the server gets more memory. As a guide, 10,000 turns occupy about 140 MB.

**`mcp.max_result_bytes`** (from 0.16.0 or earlier, for agents that use MCP servers). The value `102400` preserves the old 100 KiB cap on a stored result. It protects a rollback, after which a larger result can end its session permanently. Remove it once you're sure that you'll keep 0.20.0 and your servers have enough memory for results of up to 8 MiB.

**`models.settings`** (from 0.16.0 or earlier). When `claude-opus-4-6` or `claude-opus-4-7` runs through a model gateway or Amazon Bedrock, and requests for 128,000 output tokens are refused or throttled there, give those models `max_tokens: 64000` under this key.